# Handling a refusal in bulk Claude processing means retrying

One request in a large asynchronous Claude job comes back refused. The way forward is a retry of that request, since batches have no fallback on the server. Adding fallback settings to the submission ahead of time does not help and instead produces a validation error. The parameter at fault is `fallbacks`, which controls Server-side fallback and is unsupported in the Message Batches API.